A prompt length of 100,000 tokens divides two price tiers on one Claude model. Above that length, the per-million-token rate goes from $0.10 to $0.50 for base input and from $0.50 to $2.50 for output. Prompt caching rates rise as well: cache hits go from $0.01 to $0.05, 5-minute writes from $0.125 to $0.625, and 1-hour writes from $0.20 to $1. The model priced this way is Claude Haiku 5.5.